**Q: Weird bug: my second message in a Claude Managed Agents session returns instantly, as if the turn finished before the agent did anything. My Python client replays history. What's going on?**

The replay most likely hit the previous turn's `session.status_idle` event and treated it as the end of the new turn. A client that reads history alongside the stream, as an async-tools client does, should mark earlier idle events as seen before sending the new `user.message`. The `types` filter lists only those events:

```python
# seen: set of event IDs your handler skips
for event in client.beta.sessions.events.list(session.id, types=["session.status_idle"]):
    seen.add(event.id)

message = {"type": "user.message", "content": [{"type": "text", "text": text}]}
client.beta.sessions.events.send(session.id, events=[message])
```

With those IDs in `seen`, an old idle no longer ends the current turn.